"You've reached a Claude Tag spend limit" is the opening of a message that Claude posts in a Slack thread when usage hits a cap an admin set. Claude Tag is the Claude app in Slack, and its spend limit can be set for the whole organization or for one channel. The message reads the same in both cases, so its wording doesn't reveal which of the two limits was reached.